Marco hasn't updated the apps on his Android phone in months. He builds inventory software for a craft brewery, and he often uses that phone to dig up old Claude chats about keg tracking. A teammate asks whether the stale app matters now that the brewery's Claude Enterprise organization has a customer-managed encryption key (CMEK).

For chat search, it does. Claude for Android earlier than 1.261123 places the words typed into chat search in the request URL, and Claude for iOS earlier than 1.260916 does the same. Terms sent that way might land in logs that the organization's key doesn't cover.

The remedy is an app update. Marco moves to Claude for Android 1.261123 or later, and his teammate checks that her iPhone has Claude for iOS 1.260916 or later.